**Q: Am I right that the `/claim-chart` skill in Anthropic's litigation-legal plugin doesn't simply assume a reference I hand it is valid prior art?**

A: Yes, that's right. When mapping claim elements against prior art in patent mode, the skill tells Claude to flag whether the reference actually qualifies as prior art. It points to §102(a)(1), (a)(2) and (b) and to the cutoffs under the AIA versus pre-AIA regime. The patent's priority date, collected at intake, establishes the §102 bar and the effective filing date for that regime. If the reference's status isn't obvious, Claude is instructed to mark it this way:

```
prior-art-status: needs-evidence
```